Developers at a small mobile game studio push tiny pull requests all day, and their lead, Hana, wonders whether the security check on each one could use a different model so that work moves faster.

In the Claude Security plugin's GitHub Action, the `model` input picks the scan's model. It defaults to `fable`, and Anthropic recommends Fable. Anthropic also says that Sonnet 5.5 or Opus 5.5 performs well on smaller pull-request scans and may be a worthwhile tradeoff for development speed.

That advice has a condition attached: Anthropic recommends a final scan on Fable before merging whenever possible. Hana can set `model` to Sonnet 5.5 or Opus 5.5 for small changes in progress, by alias or by full name, and have the code scanned on Fable, the default, before it merges.